A genealogy website already provisions new engineering teams through a pipeline that creates Slack channels and GitHub repositories. One step remains manual: somebody has to remember to let Claude use the team's code, and to take that access away when the team winds down.

This is a case for the Claude Tag Bundle repositories API. A Bundle gives Claude GitHub access wherever it is attached in Slack, and the API reads and replaces its repository lists. It suits three situations: a pipeline that grants or removes a team's repositories, a version-controlled list of the repositories Claude can use from Slack, and a repository Claude should read without writing to it. The genealogy pipeline is the first case.

For a one-time change, editing the Bundle in claude.ai is the way to go. The API belongs to the Claude Tag API, a beta (header `experimental-claude-tag-2026-10-21`) for Claude Enterprise organizations only.